**Bootstrapping question: can my Access Transparency verifier learn the log's origin from the first checkpoint it downloads and pin that value?**

No. In the Access Transparency transparency log (beta), whatever the Compliance API returns starts out untrusted, so an origin copied from a response anchors nothing. The origin is the fixed string that names your organization's log, and you build it yourself from your organization UUID:

```text
axt.anthropic.com/25f6429a-3293-49bf-afed-cb312911554b
```

Substitute your own UUID after the slash. Every checkpoint (the signed statement that commits to the log's entries so far) has an origin as its first line. Compare that line with your derived string byte for byte. If they differ, reject the checkpoint immediately, before you look at its signatures or use it for anything else.